**Which system supplies which number in a report**

When a sale shows up in the accounting books, a payment processor and an online storefront, each system needs a separate job so revenue isn't summed across them. Fees and timing come from the processor. Product-level splits come from the storefront. Revenue itself comes from the books, provided the books are connected. This division of roles is the rule of thumb given in the gotchas file of report-builder, a skill in Anthropic's Small Business plugin.